**Q: Am I right that the pitch-deck skill in anthropics/financial-services expects the finished deck to keep our template's colors and fonts, with dark text on a light background for the main content?**

Correct on both counts. The Template Compliance part of the skill's Final Quality Checklist, verified before a populated investment banking PowerPoint template is delivered, checks that formatting matches the template style in colors and fonts. It also checks that production formatting is applied, meaning dark text on a light background for main content. Another item confirms that the logo is present and correctly positioned. Elsewhere the skill adds detail: body text is typically #000000 or #333333 on white or light backgrounds, while headers and accent areas may use brand colors.